Hao Tanaka manages developer laptops at a logistics firm that pays for Claude through Amazon Bedrock. Some engineers have pointed their tools at other endpoints, and the bills end up scattered across accounts. He wants each machine held to the provider the company chose.

Claude Code 2.1.285 added the `allowedProviders` managed setting, which limits which API providers a machine may use. The providers it can name are the Anthropic API, a custom endpoint, Bedrock, Mantle, Vertex AI, Foundry, Claude Platform on AWS, and a Cloud gateway. Because it is a managed setting, Hao sets it for the machine as an administrator, and he can permit Bedrock alone or Bedrock alongside any of the others on that list.